**Where `httpx2.alias_httpx()` goes**

`httpx2.alias_httpx()` is called at the top of an application entry point. In an upgrade to the `anthropic` Python SDK 1.x it serves two purposes. It replaces the job of rewriting `httpx` imports one by one, and it covers tools that patch `httpx` for instrumentation or mocking, such as `respx`, `pytest-httpx`, `vcrpy`, OpenTelemetry and Sentry. Choosing it over import edits is the project owner's decision.

```python
# first lines of the application entry point
import httpx2

httpx2.alias_httpx()
```